A `base64` source is required for images and PDFs submitted to `messages/count_tokens`, the Claude API endpoint that counts input tokens before sending. Both media types are supported there, but only with their data embedded in encoded form. An `image` block or a `document` block whose source is `url` or `file` gets `invalid_request_error` from the endpoint, even though the Messages API accepts the very same block when a message is created.